A bot built on the Zoom Video SDK for Linux can take PCM audio either as one mix of everyone or separately per user. Both forms arrive as an `AudioRawData*`, whose buffer, length and sample rate come from `GetBuffer()`, `GetBufferLen()` and `GetSampleRate()`. For all participants combined, the delegate callback is `onMixedAudioRawDataReceived(AudioRawData* data_)`. For a single user's audio, the Zoom plugin's video-sdk/linux skill overrides a callback that also receives an `IZoomVideoSDKUser* pUser`, namely `onOneWayAudioRawDataReceived`.

```cpp
virtual void onOneWayAudioRawDataReceived(AudioRawData* data_, 
                                          IZoomVideoSDKUser* pUser) override {
    // Handle individual user audio
}
```